`/v1/files` and `/v1/skills` are the paths of the Files API and the Skills API, two parts of the Claude API. The Files API uploads and manages files so that they can be used across multiple API calls. The Skills API creates and manages custom agent skills. Each path accepts `POST` and `GET`.

```http
POST /v1/files
GET /v1/files
POST /v1/skills
GET /v1/skills
```